# Test plan: three cases for a Claude API message builder

The component under test takes a Claude API response and builds the next request. Client tools are the tools this application runs. Server tools are the ones Claude runs internally, such as web search.

**Case 1: a required parameter is missing**

*Given* a `tool_use` block for `get_weather` with the `id` `toolu_01A09q90qw90lq917835lq9` and no `location` in its `input`.

*Expect* this user message:

```json
{"role": "user", "content": [{"type": "tool_result", "tool_use_id": "toolu_01A09q90qw90lq917835lq9", "content": "Error: Missing required 'location' parameter", "is_error": true}]}
```

*Reason:* the message reports the invalid call inside the conversation, and Claude can then repeat the call with the location filled in.

**Case 2: errors go through the right channel**

*Given* one fixture where a client tool throws, and another where a web search result block contains an error.

*Expect* a `tool_result` block with `is_error` set to `true` for the first fixture, and no `is_error` result for the second.

*Reason:* your code reports client tool errors. For server tools, the API already returns the error inside the tool's result block.

**Case 3: a server tool call is still open**

*Given* a response with a client `tool_use` block and a `server_tool_use` block that lacks a result block.

*Expect* two things. Every block in the user message is a `tool_result` for a client tool, and the request's `tools` array equals the previous one.

*Reason:* text after the results would end the turn early. For a server tool that Claude called directly, the request would then fail with a 400 error that names the unresolved server tool.